**Q: What problem was Classmethod trying to fix before it brought in Claude Code?**

Its engineers did not have enough time for the work that mattered. In Anthropic's customer story, the Japanese cloud integrator described the earlier situation this way: "Engineers were unable to dedicate sufficient time to the tasks they should be focusing on." The distance between the developer hours available and what projects required kept growing. That widening gap threatened Classmethod's ability to meet client expectations while also maintaining code quality. The team saw an opportunity to change how engineers allocated their time, so that they could put more attention on strategic and creative initiatives alongside their core development work.